During testing, a QA engineer at a logistics company presses the button that should begin an automatic recap in the firm's Windows meeting app, and nothing happens. Before filing a bug, he wants to rule out his own test setup.

The Zoom plugin in Anthropic's knowledge-work-plugins repository lists three prerequisites for Zoom AI Companion features in the Meeting SDK for Windows. First, the feature must be enabled in Zoom account settings. Second, starting features requires host privileges. Third, the meeting must be in progress, which is the status `MEETING_STATUS_INMEETING`.

Those three items make his checklist. He looks at the test account's Zoom settings to see whether the feature is on, confirms that the user pressing the button has host privileges, and verifies that the meeting has reached `MEETING_STATUS_INMEETING`. If any one is missing, the requirements for starting the feature haven't been met.